**`inspection-to-capa`: a requirement that cannot be located**

The `inspection-to-capa` skill is part of Anthropic's Claude for Manufacturing plugin, in the anthropics/claude-plugins-official repository on GitHub. Step 2 of its chain writes the nonconformance report (NCR), which records a finding against the requirement that it violates. When that requirement cannot be located, the skill tells Claude to block the chain at step 2 and never to invent one. It describes the block as "a complete and honest outcome."